Fitch Solutions, a credit intelligence plugin in the Claude marketplace, is described in its listing as "Built for regulated environments with enterprise-grade authentication and entitlement controls." That statement is the listing's own claim about the plugin. The same listing calls the plugin's MCP (Model Context Protocol) connection to Fitch Ratings, CreditSights and BMI content a governed one.